A consultant running a voice assistant from her office sees the spoken replies cut out and the connection time out. The assistant is the script in the ElevenLabs <> Claude cookbook (anthropics/claude-cookbooks), which relies on WebSocket-based streaming to keep latency minimal.

For WebSocket connection errors, timeouts or stream interruptions, the cookbook gives four checks:

1. Confirm that the internet connection is stable.
2. Verify that a firewall isn't blocking WebSocket connections, on port 443.
3. Try disabling any VPN or proxy temporarily.
4. Make sure API rate limits aren't being exceeded; the ElevenLabs dashboard shows usage.

Should the trouble continue after all four, the cookbook points her to the ElevenLabs Status page at status.elevenlabs.io, where she can look for service updates.